A backend developer reading through a webhook handler finds an in-memory list and a lock, even though duplicate events are already filtered by ID and the one-time signature gets erased remotely. She asks why these extra guards exist.

The Linear × Claude Managed Agents bridge quickstart (`managed-agents/linear` in anthropics/claude-quickstarts) keeps both for two reasons that its skill.md states. First, deleting `linear_route_sig`, the single-use route signature in session metadata, is a remote call, and it can fail. Second, two idle events for the same session carry different event ids, so deduplicating on the id does not catch them.

To cover those gaps, the bridge remembers delivered sessions in memory and takes a per-session lock immediately after verifying the route signature.